**What do I have to change in my integration for the watermark?**

*First Claude API project. Is there a setting I must switch on so the text gets watermarked, or a step for processing the response?*

Neither is needed. Supported Claude models produce text carrying Anthropic's text watermark, and your requests and response handling can stay as they are.

One caveat concerns developers who rely on the watermark and set the sampling parameters `temperature`, `top_p`, or `top_k`. On Claude Opus 4.6, Claude Sonnet 4.6, Claude Opus 4.5, Claude Sonnet 4.5, Claude Haiku 4.5, and Claude Opus 3 (model access on request), a non-default value for any of them means the output might lack the watermark. If you need it on those models, leave all three out.